**SubQuestionQueryEngine output for a revenue comparison**

LlamaIndex's `SubQuestionQueryEngine` generated 4 sub-questions for "Compare revenue growth of Uber and Lyft from 2020 to 2021" in the log of the Claude Cookbook's Python recipe (March 1, 2024), whose LLM is set to Claude Opus 5.5. Each went to a tool wrapping one company's 2021 10-K and was answered separately:

```
[uber_10k] Q: What was Uber's revenue in 2020?
[uber_10k] Q: What was Uber's revenue in 2021?
[lyft_10k] Q: What was Lyft's revenue in 2020?
[lyft_10k] Q: What was Lyft's revenue in 2021?
```